Still going, finished, or finished with an error: those are the three states that your application can report for a tool call when it uses async tools on the Claude Messages API, supported by Claude Opus 4.8 and newer models. A job in progress is marked `running`, which means that the call accepts additional results. A call that has ended is marked `completed`, and one that ended in an error is marked `failed`. Each value goes in the `status` field of the `tool_result` block, a field that batch processing doesn't permit.